Connection details for a remote Model Context Protocol (MCP) server go in `mcp_servers`, but the decision about which of its tools are enabled, and with what settings, goes elsewhere in a Claude Messages API request. With the beta MCP connector, that job belongs to an entry in `tools` called the MCP toolset, or MCPToolset. The entry must set `type` to `mcp_toolset` and repeat the server's name in `mcp_server_name`. It may add `default_config`, `configs`, `cache_control` or `tools`. This Python request uses only the required pair:

```python
client = anthropic.Anthropic()

response = client.beta.messages.create(
    model="claude-opus-5-6",
    max_tokens=1000,
    messages=[{"role": "user", "content": "What tools do you have available?"}],
    mcp_servers=[
        {
            "type": "url",
            "url": "https://example-server.modelcontextprotocol.io/sse",
            "name": "example-mcp",
            "authorization_token": "YOUR_TOKEN",
        }
    ],
    tools=[{"type": "mcp_toolset", "mcp_server_name": "example-mcp"}],
    betas=["mcp-client-2025-11-20"],
)
```